Nkechi enjoys tooling and has drafted a list of twenty helpers for her team's Claude Code setup, one for every chore she can think of. Before creating them, she asks whether more is better.

These helpers would be custom subagents: reusable specialists that Claude delegates to automatically when a task matches their description. Anthropic's Claude Code subagents guide acknowledges the temptation to define one for everything, but warns that flooding Claude with options makes automatic delegation less reliable. According to the guide, most teams settle on a handful of well-scoped agents rather than a sprawling roster. Nkechi trims her list to the few specialists her team keeps requesting and gives each a clear scope.